The MCP Server Evaluation Guide, part of the mcp-builder skill in Anthropic's anthropics/skills repository, explains how to write question-and-answer pairs that test whether an LLM can use an MCP server's tools. Its readability rule says answers should generally prefer human-readable formats. The examples it lists are names, first names, last names, datetimes, file names, message strings, URLs, yes/no, true/false and a/b/c/d choices. Opaque IDs are acceptable as answers, but the guide says the vast majority of answers should be human-readable.